A QA engineer was puzzled when Claude Code's two-minute countdown appeared in his terminal. Scrolling back, he saw that between the three blocked actions Claude had read several files and run a test command that his allow rules permit, so he had assumed the streak was broken.

In auto mode, a classifier model reviews Claude's actions, and three blocks in a row pause auto mode and can bring up `Claude Code will automatically block this request`. In terminal sessions with that countdown, blocks still count as in a row when Claude reads files or runs a command covered by allow rules in between. Allow rules are permission rules that pre-approve specific tools or commands. Those steps don't reset the streak, so his third block triggered the countdown. He can press the Up or Down arrow key to keep the prompt waiting.